**Five prefixes, three permissions**

Reading Transcripts and Safety Cases should be confined to five S3 prefixes: `transcripts/`, `review-cases/`, `review-responses/`, `review-summaries/`, and `review-notices/`. Any other prefix in your Enterprise Frontier Safeguards (EFS, beta) bucket should get no S3 access. Edit the IAM policies of your own users and leave the setup file's resources as they are. The permissions to add are `kms:Decrypt` on the key, `s3:ListBucket` on the bucket with an `s3:prefix` condition naming those prefixes, and `s3:GetObject` under them.